**How to get started with an artifact from the Claude for Legal gallery**

Claude for Legal has a gallery of artifacts, meaning interactive tools like dashboards and trackers that serve particular legal tasks. The steps below follow Anthropic's changelog description of how these tools work.

1. **Choose an artifact for the task.** Look beyond the six tools that the announcement lists first, because law firms and legal tech companies have built artifacts for the gallery too. Harvey Intake is one of those. For access-to-justice work, the gallery offers nine artifacts, of which five were built by nonprofit and public interest organizations.

2. **Study the example.** Every artifact in the gallery opens with an example already in place. Its purpose is to let you see how the work comes together before you supply any material of your own.

3. **Add your data and connectors.** Once the example makes sense, adapt it. Anthropic names two things that you bring at this stage: your own data and your own connectors.

4. **Follow the links on the results.** Anthropic states that each answer or output links to its source. When an artifact gives you an answer, use that link to reach the material behind it.

Suppose you want to try one of the nine access-to-justice artifacts. You would open it, read through the example it starts with, add your data and connectors, and then trace each output through its link.